An online mastering service for musicians kicks off an audio job and tells Claude so. Claude's response is cut off by `max_tokens` partway through a tool call, the service discards it, and the job completes before the next request.

The service uses async tools on the Claude Messages API, so the last `user` message still holds the call's first running result, the immediate placeholder answer:

```json
{ "type": "tool_result", "tool_use_id": "toolu_05", "status": "running", "content": "Master 31 started" }
```

A message allows one result per call, so the service swaps that block for the final result alone:

```json
{ "type": "tool_result", "tool_use_id": "toolu_05", "content": "Master 31: finished, peak -1.0 dB" }
```

"Master 31" stays in the text because the new result should keep whatever identifies the work. The message's other blocks are left untouched, including any answer to a `wait` call, which records how that wait ended.